The daily check is the regular schedule of risk detection on a self-hosted Claude Managed Agents server. Once risk detection is turned on, Claude Haiku 5.5 goes through your agents' sessions that are new or have changed and looks for risky behavior. You don't have to wait for the schedule: the console on your server has a **Run check** button that starts a check right away. Very large sessions are skipped by checks.